The operations manager of a concert venue wants an assistant for her staff, but the venue never restocks anything and its pricing system isn't connected yet. The interview in `/scaffold-commerce-agent` (commerce-builder Claude Code plugin, repository anthropics/commerce-agents) handles this by asking about one system per backend method. For a merchant agent like hers, the systems are metrics, listings, inventory and order issues, pricing, and campaigns. For a shopping agent, they are catalog and search, cart, orders, profile, policy content, and fulfillment.

Each system gets one of four states: live, sandbox, not wired yet, or absent. Absent means that the business has no such system, as a venue has no restocks and a referral surface has no cart. Her pricing system is not wired yet, which is also the default. Supplying a data export makes the backend fixture-backed.